**Which version do other people actually see?**

*An Artifact has several versions and I want the one viewers get. Is it always the newest? And why does a private Artifact have a published version at all?*

Read `published_version_id` in the response from `GET /v1/compliance/apps/code/artifacts` (Claude Compliance API). It identifies the version that a non-owner viewer would render when `read_mode`, the visibility field, permits them. If the owner pinned a version for non-owner readers, that is the one reported; otherwise it's the owner's latest. The newest version is therefore not always the answer.

When `read_mode` is `owner`, no non-owner renders any version. The field is still filled in, showing which version would be served if `read_mode` were widened. It is null for a Claude Doc or a Claude Sheet.